`npx promptfoo@latest init` is a Promptfoo command that can be skipped in the Retrieval Augmented Generation (RAG) cookbook of Anthropic's claude-cookbooks repository. The README in the cookbook's `evaluation` directory says that running it is unnecessary for this example, because that directory already contains an initialized Promptfoo config file.

```
npx promptfoo@latest init
```